**Q: Dashboard looks fine, phone's dead. Which do I believe?**

A: Believe the phone. The diagnostics reference of the ad-manager skill in Anthropic's Small Business plugin covers this case under the heading "Everything looks fine but the phone is quiet," and its instruction is "Trust the phone." It then names three things to check. The first is whether the lead form is broken. The second is whether leads are going to a mailbox nobody reads. The third is whether the tracking is double-counting. The reference lists this mismatch between healthy ad metrics and missing calls among the signals that carry real meaning when reading an account.